Lena found her finish chime too faint and raised its `gain`, the loudness of a sound layer, to 2. In the next session her dark theme appeared as usual in the Claude Desktop app's Code tab, but the speaker button was gone.

An out-of-range value in a Claude Code theme's `sound` (v2.1.329 or later) makes the whole `$.theme.set` call fail. Her JavaScript mod catches the failure inside its `session.start` hook, where `look` is the rest of the theme:

```javascript
const look = { overrideColorScheme: 'dark' }

try {
  await $.theme.set({ ...look, sound })
} catch (error) {
  $.ui.log(error.message)
  await $.theme.set(look)
}
```

The second call loads the theme without sound, which is why no button shows. The logged error sits in the transcript and names the field to fix: `sound.cues.done.layers[0].gain is a number, 0 to 1`. Lena brings that value back within 0 to 1.